Who created an Amazon Bedrock memory store can be described in four ways by the Anthropic Terraform provider. An IAM user appears as `iam_user_actor` (`arn`, `iam_user_id`), an IAM role as `role_actor` (`arn`, `role_id`) and the root user as `root_user_actor` (`arn`). A person appears as `person_actor`, identified by `issuer`, their identity provider, and `subject`, their subject there. All four are nested in the read-only `created_by` attribute of `anthropic_beta_bedrock_memory_store`, which is null if the creator went unrecorded.